A Claude Messages API response is a JSON object whose `type` is `message` and whose `role` is `assistant`. This one comes from Claude Opus 5.6:

```json
{
  "id": "msg_01XFDUDYJgAACzvnptvVoYEL",
  "type": "message",
  "role": "assistant",
  "content": [
    {
      "type": "text",
      "text": "Hello!"
    }
  ],
  "model": "claude-opus-5-6",
  "stop_reason": "end_turn",
  "stop_sequence": null,
  "usage": {
    "input_tokens": 12,
    "output_tokens": 6
  }
}
```

The `content` field is an array of blocks. `stop_reason` takes values such as `end_turn` or `max_tokens`, and `usage` reports `input_tokens` and `output_tokens`.